Three situations beyond expiry come up over the life of a Claude Enterprise MCP tunnel, and each has a matching action. A tunnel that you no longer use and have retired should be removed. A Helm install that has to sit at the tunnel client limit needs a different rollout strategy. And when you want a new route or a new setting to reach the install, the procedure is called applying a change.